Platform support for the tool search tool, which lets Claude find and load tool definitions on demand, covers the Messages API on these platforms:

- Claude API
- Amazon Bedrock
- Claude Platform on AWS
- Claude Models on Google Cloud (Anthropic managed)
- Claude Models on Google Cloud (Google managed)
- Microsoft Foundry

Amazon Bedrock (`bedrock-runtime`) supports it as well, with one condition: the request has to go through the InvokeModel API, since the Converse API does not offer tool search.